The stricter width and height limit of the Claude API applies to each image in a request that holds more than 20 images, a count that a computer use loop can reach as screenshots pile up. Screenshots of 1920x1080 or smaller fit within it. Screenshots that exceed it should be resized before they are first sent. An application that prunes (removes older screenshots) and keeps captures above this limit should prune often enough to stay at 20 or fewer images.